Leads at Rafael's tutoring service are up since he put more money into ads, and his instinct is to push harder. Yet each new inquiry seems to cost more than the last.

That pattern has a name in the ad-manager skill of Anthropic's Small Business plugin: a saturating channel. According to the skill, rising spend together with rising cost per result means the audience is running out. It calls "It's working, spend more" the most expensive wrong call in paid ads.

The skill's sample shows how the mistake happens. A campaign's leads rise from 21 to 34, prompting a recommendation to double the budget, while spend went from USD 900 to USD 1,840 and cost per lead climbed from USD 43 to USD 54. Volume grew because spend grew, and each extra dollar bought less. Rafael should compare cost per lead across periods before counting more leads as success.